**MCP tool annotations: what they tell a host**

Tool annotations in the Model Context Protocol (MCP) describe a tool to a host, the application such as Claude for Desktop that connects to an MCP server. They can say that a tool only reads data and that the data comes from an outside service. With that information a host can, for example, run the tool without asking the user to confirm each call. Annotations are hints and not guarantees, so a host should rely on them only for servers it trusts.